**The Circleback Connector for Claude**

Circleback is one of the connectors listed in the Claude marketplace. A connector, in this sense, is an add-on that gives Claude access to context held in another service, and the Circleback connector brings context from Circleback into Claude. Its marketplace listing carries the one-line description "Search and access context from meetings" and offers an "Add to Claude" button.

Meetings are the headline subject, but the connector reaches further than that. The listing names six kinds of material that users can search and access: meeting notes, transcripts, calendar events, emails, people and companies. It closes that list with "and more," so the six are not presented as a complete inventory.

The connector does its work through tools, which are named operations that it makes available to Claude. Circleback provides nine of them:

1. SearchMeetings
2. SearchTranscripts
3. GetTranscriptsForMeetings
4. ReadMeetings
5. FindProfiles
6. FindDomains
7. SearchCalendarEvents
8. SearchEmails
9. SearchSupportArticles

Each name begins with one of four verbs. Five start with "Search": SearchMeetings, SearchTranscripts, SearchCalendarEvents, SearchEmails and SearchSupportArticles. Two start with "Find," namely FindProfiles and FindDomains. The remaining two verbs appear once each, in GetTranscriptsForMeetings and ReadMeetings. The marketplace listing gives these tools by name only, without individual descriptions.